Pyvar Arch Compute, a Claude marketplace plugin containing architecture notes for contributors to the pyvar codebase, shows Verified as its developer tier. In the Claude marketplace, a Verified plugin is one that comes from a developer whose identity Anthropic has verified, so the label describes a check on who the plugin's developer is.